A colleague clicks a link to a Claude plugin and is told that it isn't available. The cause to check is whether the plugin's owner has shared it with that person, because such links work only for existing recipients. On Team and Enterprise plans, the owner first adds the colleague in the plugin's Share dialog, and the URL then opens the plugin for them. The owner gets that URL by clicking "Copy link" in the same dialog.